**`tool_use` and `server_tool_use` response blocks in the Claude Messages API (beta)**

A `tool_use` block in a beta `POST /v1/messages` response has `id`, `name` and `input`, plus two optional fields. One is `caller`. The other, `toolset_name`, gives the toolset family when the call is to a toolset member; it is a string or null, 1 to 64 characters long, matching `^[a-zA-Z0-9_-]+$`. A `server_tool_use` block represents a call to a server tool such as `advisor`, `web_search` or `web_fetch`. Its fields are `id`, `name`, `input` and an optional `caller`.